The human advisor gives the advice, and Claude does the heavy lifting. That is how Anthropic describes the division of labor in its offering that connects Claude to the tools an advisory firm already runs on. The description appears on the page for an on-demand webinar about that offering, which is named Claude for Financial Advisors.